The buttons at the bottom of an inline visual from Claude send a follow-up. Clicking one makes a new visual appear below, and the first visual stays in place so the user can scroll between the two. Inline visuals are the diagrams, charts and tools that Claude builds within a chat answer. They are offered on all plans while in beta, on claude.ai web and in the desktop apps, but not yet on mobile.